Order of startup code decides which Claude API calls get traced in a TypeScript service. If a service sends a request through `@anthropic-ai/sdk` during boot and that request should appear as an OpenTelemetry span, the tracer provider must already be registered when the request goes out. Putting the registration at the top of the entry file, ahead of any SDK call, meets that condition. The registering call comes from `@opentelemetry/api`:

```typescript
import { trace } from "@opentelemetry/api";

// Runs ahead of the first Anthropic SDK call to be traced.
trace.setGlobalTracerProvider(provider);
```